Marcus runs developer tooling for a logistics company. Two of his scripts act on Claude Code's tool calls: one rewrites the input and the other checks it. Sometimes the rewrite seemed to vanish when both scripts responded, and on one machine the checking script ended with exit code 127.

Both scripts are PreToolUse hooks, which answer a tool call before it runs, and the rewritten input is a hook's `updatedInput`. Claude Code 2.1.326, released on November 16, 2026, improved how `updatedInput` is kept when more than one hook answers a tool call, so the rewrite ran in more cases. The release said more cases, not every case.

The same version improved the error for a PreToolUse hook that exits 127: it says that the hook's check may not have run. Marcus should not count such a call as checked. Running `claude --version` shows what each machine has installed.